# Maintenance calendar: Claude Platform dates from October 30 to November 30, 2026

**October 30, 2026: deprecation.** Anthropic deprecated fast mode for Claude Opus 4.8. *Task:* search for requests that combine these two values:

```json
{
  "model": "claude-opus-4-8",
  "speed": "fast"
}
```

**November 2: new beta.** Message threads came to the Messages API with the `message-threads-2026-08-12` beta header. Because the server kept the conversation, follow-up requests held only new messages, which reduced request size and time to first token for long conversations and agent loops. *Task:* measure the gaps between turns. A thread expired 5 minutes after its last request, and deletion followed no more than 1 hour after last use.

**November 3: watermark.** Text from Claude Mythos 5, Claude Opus 4.7, and Claude Sonnet 4.6 was announced as carrying Anthropic's text watermark on supported platforms. *Task:* note any Claude Sonnet 4.6 calls with a non-default `temperature`, `top_p`, or `top_k`, since their text might not carry it.

**November 4: SDK error codes.** Each API error began to carry the API's error code, message, and details, with one exception class per code (a constant in Go). *Task:* upgrade to the latest SDK version, then replace logic that parses error response bodies.

**November 9: Dreams.** Dreams, a research preview, added Claude Fable 5.2 to its supported models. *Task:* none, unless the team uses Dreams.

**November 30: removal.** This was the date set for removing fast mode on Claude Opus 4.8, after which the request values shown above would return an error. *Task:* migrate to Claude Opus 5.5 to continue using fast mode.